**I keep seeing a Cloudflare listing in the Claude marketplace. What is it actually for, and does it only cover a small slice of Cloudflare?**

The Cloudflare connector, listed in the Claude marketplace on claude.com, is meant for building websites and applications and for managing your Cloudflare account. It is not limited to a small slice: Cloudflare's listing says it lets you "Use the whole Cloudflare API from Claude." The API here is Cloudflare's programming interface, the layer through which software reads and changes account resources. You add the connector from its marketplace page with the Add to Claude button, and from then on Claude can work against that API on your behalf.